`vault.deleted` and `memory_store.deleted` both announce the removal of a container in Claude Managed Agents, yet they treat the contents differently. A `vault.deleted` webhook is accompanied by one `vault_credential.deleted` per underlying credential. A `memory_store.deleted` webhook stands alone: the deletion cascades to the store's memories and versions without per-memory events. Neither leaves an object to fetch, so each event is final.